**Q: I'm building a month-end close page for Anthropic's small-business plugin. Is there a standard way to show how many steps are finished?**

Yes. The plugin's shared style file, `small-business/shared/artifact-style.md` in the knowledge-work-plugins repository, defines a "checklist with progress" component. It is meant for a close process like yours or for an onboarding step list, and it shows a progress line such as "3 of 9 done" above the individual steps.

One rule governs that progress line: "Count derives from the items, never hand-typed, so it can't drift out of sync." Work the number out from the checklist items themselves. A figure typed in separately can end up disagreeing with the boxes that are actually ticked, and deriving it prevents that.